**Timeline: one correction followed through two Managed Agents sessions**

A memory store is a collection of text documents that outlives a Claude Managed Agents session. Memory stores are in beta. This timeline follows one piece of knowledge on the Claude API, in a cloud sandbox.

**Agent creation.** A developer defines a data-analysis agent and enables the agent toolset. The step is required, because the agent reads and writes memories with the same file tools it uses on the rest of the filesystem.

**Session one opens.** The attached store appears as a directory in the sandbox. The platform adds a note about that mount to the system prompt, so the agent knows where to look. The store's `description` is also passed to the agent and says what the store holds.

**During session one.** An analyst points out that the company's fiscal year begins in February. The agent writes this into a memory, which is one document in the store addressed by a path. The write creates an immutable memory version.

**Session one closes.** State that the agent built up in the session is gone. The document in the store remains.

**Between sessions.** The developer opens the memory in the Claude Console and tightens the wording. The API allows the same direct edit. This change produces another immutable version. Versions form an audit trail and give point-in-time recovery if an edit turns out to be wrong.

**Session two opens.** Every session starts with a fresh context by default, and this one is no exception. With the same store attached, the fiscal-year note is available in the mounted directory.

Amazon Bedrock differs in how access works: no directory is mounted in the sandbox, and the agent reaches the store through memory tools that the service runs.